**Q: Implementing the MCP tasks extension. The background request dies with a JSON-RPC error halfway through. What should the next poll return?**

The task moves to the `failed` status. In SEP-2663, the MCP Tasks Extension proposal created 2026-04-27, this applies when a task's underlying request encounters a JSON-RPC protocol error during execution.

Two fields matter in the response to `tasks/get`, the method clients use to poll. It MUST include an `error` field containing that JSON-RPC error, and it SHOULD include a `statusMessage` field with diagnostic information about the failure.

Keep `failed` for JSON-RPC errors only: a tool result with `isError: true` uses `completed`. SEP-2663 is a Final historical record, so check the current MCP specification for authoritative requirements.